**The Intercom connector in Claude**

The Intercom connector lets the Claude app pull Intercom conversations so that they can be analyzed as user feedback. It is one of Claude's connectors, which link Claude to the tools where support and feedback data lives. To turn it on, open Settings > Connectors, find the Intercom connector and enable it. After that, a prompt such as "Pull all Intercom conversations from the past 90 days" brings those conversations into the analysis.